The values `allow` and `automatic` in the example response of the Claude API's beta List Slack Workspaces method (`GET /v1/organizations/claude_tag/slack_workspaces`) are not bare strings. Each is wrapped in an object with a `type` member:

```json
"guest_policy": {"type": "allow"},
"reply_mode": {"type": "automatic"}
```

Alongside these two objects are a boolean, `enabled`, and three strings: `model`, `instructions` and `environment_id`. All six belong to the Claude Tag workspace's `settings` object.